# Why a plugin server asks for a second sign-in

A user of Claude Desktop on 3P who has signed in to a plugin's remote MCP server for chats and tasks still has to sign in for **Code**, and the reverse is also true. When the server requires OAuth, the app needs one sign-in for **Code** and another for everything else. Both begin at the server's row, which is listed under **Connectors** once the user selects the plugin in **Plugins**.